**How do I stop my executor from asking the advisor too often, and does the request blow up at the limit?**

Set the optional integer `max_uses` on the advisor tool definition in the Claude Messages API (beta, header `advisor-tool-2026-03-01`). It limits how many times the executor, the model running your request, can consult the advisor model in one turn. If you leave it out, the number of calls is unlimited.

```json
{"type": "advisor_20260301", "name": "advisor", "model": "claude-opus-5-6", "max_uses": 3}
```

Reaching the limit does not fail the request. Any extra call gets an `advisor_tool_result` block whose content is an error:

```json
{"type": "advisor_tool_result_error", "error_code": "max_uses_exceeded"}
```

The executor then carries on with the task and receives no more advice in that turn. This option belongs to the Messages API; the Managed Agents `advisor` setting has no `max_uses`.